A home-brewing coach on Claude Haiku 4.5 writes the opening words of the model's reply for several purposes: to stop it declining ordinary fermentation questions, to restate the current batch, to resume a cut-off recipe, and to skip introductory chatter. This technique is called prefill, and Claude Sonnet 5.6 returns a 400 error for it.

Three of those jobs move into the user turn of the Messages API request:

* **Unwanted refusals:** clear instructions in the user message are usually enough.
* **Context reminders:** put the batch details in the user turn.
* **Continuations:** send a message such as "Your previous response was interrupted and ended with `[previous_response]`. Continue from where you left off."

The fourth job goes elsewhere. To suppress preambles on Claude Sonnet 5.6, ask for a direct answer in the system prompt.